**Bootstrap endpoint for Office agents**

A bootstrap endpoint is a JSON endpoint that an organization hosts and that the Office agents add-in calls at startup. In a direct provider deployment on Microsoft Office (Amazon Bedrock, Google Vertex AI, or a gateway), it can supply a custom OpenTelemetry collector by including the two collector keys, the base URL and the optional authentication headers, in its response body:

```
{
  "otlp_endpoint": "https://otel-collector.your-domain.com",
  "otlp_headers": "Authorization=Bearer <token>"
}
```